Each morning Kwame opens Jira, finds his most urgent ticket, copies the description, and pastes it into the terminal so Claude Code knows what to work on. The routine feels like a step backward.

An MCP connector removes the copying by wiring Claude Code into the tracker itself. One config file named `.mcp.json`, placed at the project root, connects Claude to GitHub, Jira, Linear or whichever issue tracker the team uses. With that file in place, Kwame can ask "what's the top-priority issue assigned to me?" and follow with "go ahead and fix it" in the same conversation. Claude looks up the issue and then works on the fix, with no ticket text pasted by hand. He can also skip writing the file himself by asking Claude to set up the Jira connector in the repo.